A pet-insurance comparison site has only ever called Claude Opus, and its backend lead wants to know what other model families can go into the routing config on Claude Platform on AWS, the Anthropic-operated offering accessed through an AWS account. Three more families are available there:

* Claude Fable: `claude-fable-5-2` (5.2), `claude-fable-5-1` (5.1) and `claude-fable-5` (5).
* Claude Sonnet: `claude-sonnet-5-6` (5.6), `claude-sonnet-5-5` (5.5), `claude-sonnet-5` (5) and `claude-sonnet-4-6` (4.6).
* Claude Haiku: `claude-haiku-5-5` (5.5) and `claude-haiku-4-5` (4.5).

Each string goes directly into the `model` field of a request. The IDs are the same ones the first-party Claude API uses, without Bedrock-style ARNs or an `anthropic.` prefix, so the lead can copy them into the config as written.